**Q: I heard Claude added some kind of page for seeing what coworkers have built. When did that come out, and what is it called?**

It is called Explore. Anthropic's Claude changelog announced it on December 9, 2026, under the heading "Explore is now in beta." Explore is a new page in Claude for finding artifacts that your coworkers share and building on them. Artifacts here are things like dashboards and calculators. At the time of that announcement, the beta was available on web and desktop, and it covered eligible Team and Enterprise plans. The changelog entry files it under the product Claude and the feature Artifacts.